**`BetaManagedAgentsEnvironmentVariableAuthResponse`**

`BetaManagedAgentsEnvironmentVariableAuthResponse` is the `auth` shape that the Claude API returns for an environment variable credential in a Managed Agents vault (beta). It has four fields. `type` is `"environment_variable"`, and `secret_name` is the name of the environment variable. `networking` states the outbound hosts on which the secret value is substituted, and `injection_location` states where in the outbound request that substitution happens. The secret value itself is never returned.